An account manager with a long client list writes tailored notes for only her biggest customers, because each one takes so long. She wonders whether anyone in a similar job has found a way to cut that time.

Sarah Caruthers, Senior Customer Success Manager at HubSpot, described the same bind in HubSpot's Claude case study. Speaking of her work before Claude, she said: "It would take me an hour, maybe even more, to create personalized content for a customer. I had to reserve that personalization for key customers rather than applying it to my full book of business." HubSpot's customer success managers now use Claude to generate personalized follow-ups. According to the case study, managers who once spent hours crafting them now generate them in minutes, which frees time for deeper strategic conversations.